**Q: I'm asking our admin for a key so a job can sync plugins on a Claude Tag Bundle. Will `write:claude_tag` cover everything the job does?**

Not a full sync. Ask for an Enterprise Admin API key with three scopes, and put it in `ANTHROPIC_API_KEY`:

| Scope | Purpose |
|---|---|
| `read:claude_tag` | Read a Bundle's plugins |
| `write:claude_tag` | Change them |
| `read:plugins` | Find your organization's plugin IDs |

You also need the ID of the Bundle (the object that gives Claude tools in Slack), which starts with `capp_`, and the general Claude Tag API prerequisites still apply. The API is in beta and open to Claude Enterprise organizations only. Limit who holds the key, because `write:claude_tag` alone is enough to add a plugin, and plugins add code to sessions.